**`ZOOM_SDK_SECRET` stays out of clients**

`ZOOM_SDK_SECRET` is the environment variable holding the secret used to generate Zoom Meeting SDK signatures. The Meeting SDK reference in the Zoom plugin for Claude, a partner-built plugin in Anthropic's knowledge-work-plugins repository, attaches a warning to it: "Never expose `ZOOM_SDK_SECRET` in frontend/mobile clients." The variable is required, and its value comes from the App Credentials of the Meeting SDK app in Zoom Marketplace.